**Session profile: "How to integrate Claude into your daily life"**

At Code w/ Claude 2026 Tokyo, Yuta Hayashi of Determinant, Inc. was the speaker for a session titled "How to integrate Claude into your daily life." It was scheduled on the Builder stage, one of the event's two talk stages alongside the Founder stage, for 11:30 – 12:00 Japan Standard Time (JST). Hayashi presented it in Japanese.

The title points to everyday use, but the session's own description, written in Japanese, centers on building products. It names two subjects. The first is how far the process of developing a product can be automated with Claude. The second is practical knowledge for getting past the anxiety caused by the flood of information in the AI era, and for putting that information to work on the product one is building at the moment.

A talk in Japanese was the less common case at this event. Most sessions at Code w/ Claude 2026 Tokyo ran in English, and the agenda marked the ones given in Japanese, as it did for Hayashi's with the note "presented in Japanese." Live simultaneous interpretation was available in both directions throughout the event, so an attendee who spoke only English could still follow Hayashi's session, and a Japanese speaker could follow the English talks. Office hours were the one part of the program with a single stated language: they were held in English.